**Simplifications to reject in a manual MCP tunnel deployment**

Some lines in the manual Docker Compose install of MCP tunnels on Claude Platform (research preview) look removable. Each of the following edits takes out something the deployment depends on.

**Dropping `--url` from the cloudflared command.** The `cloudflared` container forwards incoming tunnel requests to the proxy, and the flag names the target:

```yaml
command: tunnel --no-autoupdate run --url http://localhost:8080
environment:
  - TUNNEL_TOKEN
network_mode: "service:mcp-proxy"
```

The manual flow pushes no ingress rules, so cloudflared without `--url` has nowhere to send traffic and answers every request with a 503.

**Removing `network_mode`.** The value `"service:mcp-proxy"` makes cloudflared share the proxy's network namespace. That sharing is the reason `localhost:8080` inside the cloudflared container reaches the proxy.

**Omitting `tunnel_domain` from `config/mcp-proxy.yaml`.** The field is mandatory. The proxy removes this suffix from an incoming hostname and searches `routes` for the subdomain that remains. With the domain `abcd1234.tunnel.anthropic.com`, the hostname `echo.abcd1234.tunnel.anthropic.com` reduces to `echo`.

**Leaving the server key readable only by its owner.** The proxy container runs as UID 65532, not as root, and reads `data/tls.key` over a bind mount. A host-owned file without the world-read bit cannot be opened from that container, so the install includes this command:

```bash
chmod 644 data/tls.key
```

**Skipping CA registration.** Anthropic verifies the proxy's inner TLS handshake against the certificate authority registered for the tunnel. A **Needs certificate** badge by the tunnel's name in the Claude Console stays until a certificate is registered. Use **Add certificate** in the **Certificates** section of the tunnel detail page and upload or paste `data/ca.crt`.